**I already have Pydantic models in my Python app. Do I need to hand-write JSON schemas to get structured outputs from Claude?**

No. In the Anthropic Python SDK, the recommended method is to pass the Pydantic model as `output_format` to `client.messages.parse()`. With `Anthropic` imported from the SDK:

```python
from pydantic import BaseModel


class ContactInfo(BaseModel):
    name: str
    email: str


client = Anthropic()

response = client.messages.parse(
    model="claude-opus-5-6",
    max_tokens=1024,
    messages=[
        {
            "role": "user",
            "content": "Extract the name and email: John Smith (john@example.com)",
        }
    ],
    output_format=ContactInfo,
)

print(response.parsed_output)
```

The SDK does four things with `ContactInfo`. It transforms the model's schema, sends it as `output_config.format`, validates the response, and returns the parsed model in `response.parsed_output`.